Jentic, an API search listing in the Claude marketplace, takes a plain-language description as its input. The user explains what they are building, and Jentic returns the APIs that fit. According to the listing, each result comes with three kinds of detail: the API's endpoints, its auth (how it authenticates callers), and its rate limits.